**Can a key pair connect Claude Tag to Snowflake?**

An admin who hopes to link Claude Tag to Snowflake with a key pair cannot do so, because the Snowflake connector has no support for key-pair authentication. The method it accepts is a programmatic access token issued by Snowflake. The admin generates one in Snowsight, Snowflake's web interface, for the dedicated user that Claude connects as.